Asking Claude on Google Cloud's Vertex AI about a PNG takes a user message made of a list with two entries, one holding the picture and one holding the question. In Python, with `image_bytes` as the base64 string of the file, the list looks like this:

```python
[
    {
        "type": "image",
        "source": {
            "type": "base64",
            "media_type": "image/png",
            "data": image_bytes,
        }
    },
    {
        "type": "text",
        "text": "What do you see in this image?"
    }
]
```

The first entry, marked `"type": "image"`, is called an image block. The second is a text block.